A Claude Code session that uses a Claude Console sign-in or federation credentials can run outside the Claude Enterprise HIPAA configuration, and deploying the recommended managed settings to computers doesn't fully prevent that. Server-managed settings need attention too. Organizations that use them alongside settings on computers should ask an Owner to copy the recommended keys into them. Those keys are `forceLoginMethod`, `forceLoginOrgUUID`, `allowedProviders`, and `cleanupPeriodDays`, and each organization remains responsible for confirming that its configuration meets its own needs.